Moving from an API key to an authentication token on a copied Claude API client takes only the new credential. In the TypeScript SDK v1, `client.withOptions({ authToken })` is enough, without the accompanying `apiKey: null`. The Python SDK v2 swaps credentials of any kind the same way, and it also exchanges the base URL and headers supplied by the previous config or profile for those of the new credential, while preserving an explicitly passed base URL. The Python methods with this behavior are `copy()` and `with_options()`.